Priya is writing an integration for her company's conference rooms and wants to know how many calls exist for hardware, places and labels before she estimates the work. The Zoom Rooms API reference, the file `rooms.md` in the rest-api skill of the Zoom plugin in the anthropics/knowledge-work-plugins repository, gives her the counts. It groups endpoints by tag: Zoom Rooms Devices has 2 operations, Zoom Rooms Location has 10, and Zoom Rooms Tags has 7.

Every path in those groups is relative to one base URL:

```
https://api.zoom.us/v2
```

The reference mirrors the official Zoom API Hub OpenAPI document, so it suits endpoint discovery and inventory. It also tells her to check each API Hub operation page for the exact scopes before implementation, because scopes are defined per operation.